The plan produced by a repeat apply needs a look when you repair a customer-owned Google Cloud Storage bucket for Enterprise Frontier Safeguards (EFS, in beta): confirm that it destroys nothing. Applying again, with the values unchanged, is the fix when altered grants or settings broke the bucket. A deleted custom role and a disabled key version have their own repairs. Any cause outside these three goes to your Anthropic account team.